**How to build the postmortem PDF in "Ship Your First Managed Agent"**

These steps follow the postmortem-report skill, the instruction file that the agent uses in this workshop sample from Anthropic's anthropics/cwc-workshops repository.

1. **Begin with existing work.** The workshop's investigator agents, one per on-call alert, leave their findings in `/workspace/findings/*.json`. Read those instead of investigating again, and follow any postmortem conventions found in team memory.

2. **Pick a tool.** The skill states that Python with matplotlib and pandas is installed in the sandbox, along with pandoc and LaTeX. `matplotlib.backends.backend_pdf.PdfPages` writes multi-page PDFs. Use whichever can be done fastest.

3. **Compute a chart.** At least one chart must come from real data, calculated in the script from `/mnt/session/uploads/app.log`. The skill's examples are p99 latency or error rate per minute for each paged service. Mark the deploys on the chart.

4. **Work quickly.** Write one script, run it, and fix it only if it errors. The report should be two to four pages long. Wrap the title and any long table cell so that nothing runs past the margins, and do not render the PDF to images to inspect it.

5. **Save it where the user can get it.** Write the file to `/mnt/session/outputs/postmortem.pdf`. Only files under `/mnt/session/outputs/` reach the user.

6. **Report briefly.** Tell the user the file name in one or two sentences, and leave the report's text out of the chat.